The `infringement-triage` skill, part of the ip-legal plugin in Anthropic's claude-for-legal repository, tells Claude to load the practice profile before doing the analysis. That profile is the file `~/.claude/plugins/config/claude-for-legal/ip-legal/CLAUDE.md`. Claude pulls five items from it: the role from `## Who's using this`, the enforcement posture from `## Enforcement posture`, the registered-in and enforce-where jurisdictions from `## IP practice profile`, the integrations from `## Available integrations`, and the decision posture from `## Decision posture on subjective legal calls`.